A Claude Code mod, code supplied by a plugin, can block a `/resume`, `/clear`, `/branch` or `/rewind` by vetoing the `session.load` event. To follow whether the session is busy, waiting or idle, it listens to `session.state`. To perform a resume, clear, branch or rewind itself between turns, it calls `$.session.load`. All three date from Claude Code 2.1.333. Hooks already registered on `*` or `session.*` start receiving the two events as well.